Writing her first workflow for Claude, a junior developer notices that many steps in her company's repositories are handed a credential for talking to GitHub, and she wonders whether Claude's step will break without one. In the Claude Code GitHub Action, that credential is the `github_token` input, which sets the token used for GitHub operations. It is optional. When it is omitted, the action authenticates as the Claude GitHub App, so this step needs no GitHub token line:

```yaml
- uses: anthropics/claude-code-action@v1
  with:
    anthropic_api_key: ${{ secrets.ANTHROPIC_API_KEY }}
```

She should avoid copying in `github_token: ${{ secrets.GITHUB_TOKEN }}` out of habit. GitHub doesn't trigger workflows on commits made with the default `GITHUB_TOKEN`, so CI wouldn't run on Claude's commits. A team that does want to set the input can pass a custom app token.